Two lists disagree at a medical device company. The docketing software that the patent team pays for shows one due date for a patent, and the working list that in-house counsel keeps with Claude shows another. Counsel wants to know which one to trust.

The portfolio skill in the ip-legal plugin of Anthropic's claude-for-legal repository settles this in its `/ip-legal:portfolio --update` mode. When an IP management system such as Anaqua or CPA Global is connected, the skill tells Claude to pull the latest docket, reconcile it with the skill's register (the `portfolio.yaml` file), and flag mismatches. The IP management system is the system of record, and it wins. The register is updated to match it. If the register held anything that the system lacks, Claude is told to surface it, so counsel gets to see it.